"Published" is a design system option in standalone Claude Design (claude.ai/design) that influences sharing when the design system moves to Claude. Turning it off before the move keeps that design system from being shared with the whole organization; it arrives shared only with its owner and the people added by name. Turning it off after the move changes nothing in Claude. The organization's default design system should be kept published.